# Billing addresses and tax calculation for Claude purchases

Taxes on Claude purchases are calculated from the billing address on the account. The address should represent the primary place of business that receives the product.

How the address gets set depends on the plan type, and the plans fall into two groups.

**Accounts where the address follows the payment method.** On Claude Pro, Max and self-serve Team plans, the billing address is set automatically to match the billing address of the payment method. Self-serve Claude API accounts, meaning those in usage tiers 1-4, also have a billing address that is tied to the payment method. Customers in this group change the address by updating the payment method.

**Accounts where the address is edited directly.** Sales-assisted Team plans and Enterprise plans can update the address in Settings > Billing > Billing Addresses, and a change made there takes effect immediately for future invoices. Customers on paid API contracts also edit the address directly, in the Claude Console under Settings > Billing > Billing Addresses.

Two product names appear in both groups. A Team plan belongs to the first group when it is self-serve and to the second when it is sales-assisted. Claude API access belongs to the first group when it is self-serve in usage tiers 1-4 and to the second when it is under a paid contract. Knowing only that a company "uses Team" or "uses the API" is therefore not enough to say where its billing address is managed.